**Plan file location and web session attribution in Claude Code**

Commits and PRs created from Claude Code web sessions started carrying session URL attribution in release 2.1.9. Users who wanted to choose the location of their plan files were served by the same release, which made that storage location customizable through a new setting. The setting is called `plansDirectory`.